During intake, a student meets a man who was never paid on a handshake deal several years ago, and she wants a rough sense of how long Illinois gives him to sue. The Claude for Law School Clinics plugin has a placeholder file of typical deadline ranges, `legal-clinic/references/plausibility-bands/IL.md`, with three statute-of-limitations rows. It suggests typically about 5 years for an oral contract (735 ILCS 5/13-205), about 10 years for a written contract (735 ILCS 5/13-206) and about 2 years for personal injury (735 ILCS 5/13-202). These figures are unconfirmed hints. Each appears in a form like `[FILL IN — typically ~5 years]`, each note ends with "confirm", and the supervisor is meant to fill in and verify them. The citation gives the student the rule to recompute against.